Jamf's performance review skill is presented in Anthropic's Claude Cowork deployment guide as an illustration of the jump from Level 1 to Level 2, that is, from getting a finished deliverable to encoding the workflow as a skill. Jamf's HR team had run the review process by hand against its spreadsheet enough times to know exactly what "good" looked like. Encoding it took 45 minutes because the workflow was already proven, and the skill just made it repeatable.